**Q: We're a clinic on the Team plan, and patient details do show up in Slack sometimes. Can we just limit Claude Tag to a few safe channels?**

Don't deploy Claude Tag in that workspace. If protected health information (PHI) may be present in a Slack workspace and your organization is on a Team plan, the recommendation is to keep Claude Tag out of it.

The recommended setup for workspaces with PHI is an allowlist built from per-workspace and per-channel enable switches, and those switches are an Enterprise-plan capability. For channel control, a Team plan has name-based blocked channel patterns instead. Team plans also can't enable HIPAA. On any plan, Claude Tag is not a HIPAA-eligible service under Anthropic's Business Associate Agreement, so PHI should never be submitted to it.